**Discounted, counted, or streamed schema requests**

Suppose a team has many documents to turn into schema-following JSON with Claude. Sending the work through batch processing earns a 50 percent discount. The team can measure a request with token counting, which skips schema compilation, and can use streaming where it wants to receive an answer piece by piece. Each of these options is supported by structured outputs on the Claude API, the feature that holds a response to a supplied schema.